**Showing that a model override took effect**

For a per-session override to be visible as the resolved snapshot, the displayed model has to come from the API rather than from what the browser remembers. The header picker in the road trip planner (anthropics/claude-quickstarts) therefore reads `session.agent.model` from the API response. Validation happens server-side: the requested `model` is compared with one list shared by the picker and the check, kept in `src/lib/models.ts`.